**The name says "anything". So the Domain for Anything plugin from WeInc accepts literally any URL I give it?**

No. Domain for Anything by WeInc, a plugin in the Claude marketplace, can point your domain at any https page, which covers a Notion page, a Linktree, a Shopify store, a booking page, a Google Doc and other pages served over https. Four kinds of destination are refused, though: shortened links, downloads, non-https addresses and fake sign-in pages. If you hand Claude a shortened link or a plain http address as the destination for your domain, the plugin will turn it down.